**Is a tight budget enough to contain a risky workload?**

*We run a trusted internal agent and a public-facing one on Claude Managed Agents with a single key that reaches several workspaces. Both have small budgets. Good enough?*

A budget limits spending only. In Claude Managed Agents (beta), it places no restriction on what the agent does before it reaches the cap.

Put workloads with different trust levels in separate workspaces, and confine each workload to just one. Where you can, authenticate with a Workload Identity Federation rule enabled only in that workspace. Otherwise, use an API key scoped to it. Your shared key works against that separation, because a workload with access to several workspaces can act in any of them.